Some agents need nothing beyond the web. For such an agent, working from pictures of an entire desktop is no longer the only route, because it can now read a page directly. The Anthropic API toolset that makes direct page reading possible is the browser use tool, identified as `browser_toolset_20260801`, a client toolset that operates in a browser hosted by the developer's application.